Each night a software company has Claude click through its web app to test the signup flow, with nobody watching. The engineers wonder whether the automatic screening of page content suits a run where no person is present, and how to turn it off.

The screening comes with the browser use tool (`browser_toolset_20260801` on the Claude API). Classifiers scan what the browser returns for prompt injections and steer the model to check whether a flagged instruction really came from the developer. This protection isn't ideal for every use case, and runs without a human in the loop are one example. To opt out, the company contacts support at https://support.claude.com/en/.

The other precautions remain important even with the classifiers on. They include an isolated container or virtual machine, a credential-free browser profile, a domain allowlist, and URL scheme checks in the `navigate` handler.